**How long is the earnings update from Anthropic's equity-research earnings command, and how is it laid out?**

It is specified at 8-12 pages and 3,000-5,000 words. The earnings command in the anthropics/financial-services repository assigns the pages this way: page 1 is a summary with the rating and price target, pages 2-3 give the detailed results analysis, pages 4-5 cover key metrics and guidance, pages 6-7 present the updated investment thesis, and pages 8-10 deal with valuation and estimates. A sources section with clickable hyperlinks follows. For pages 2-3, the template lists segment-by-segment analysis, a geographic breakdown and the key drivers of the beat or miss.